# Decision guide: when to use scientific-problem-selection, and which way in

**Does the skill apply?** The scientific-problem-selection skill in Anthropic's bio-research plugin (repository `anthropics/knowledge-work-plugins`) is a set of instructions for Claude. Its description says to use it when a user asks to pitch a new research idea, work through a project problem, evaluate project risks, plan research strategy, navigate decision trees, or choose what scientific problem to work on. The description quotes five typical requests: "I have an idea for a project", "I'm stuck on my research", "help me evaluate this project", "what should I work on" and "I need strategic advice about my research".

**Which entry point fits?** Claude is told to offer three at the start, an approach that the skill says meets scientists where they are and sets a collaborative tone.

- Someone with an idea for a new project pitches it, and the two work it up together.
- Someone facing a problem in a current project shares it for joint troubleshooting.
- Someone with a strategic question asks it, and the two navigate the decision tree together.

**If the question is strategic, which modules apply?** Claude first summarizes the question, noting its broader context and drawing out its crux. It then asks whether the setting is a current or a future project and requests more detail on the user's thinking. From there it draws on the numbered modules most appropriate to the question:

| Need | Modules |
|---|---|
| Future project planning (ideation, risk, optimization, parameters) | Skills 1-4 |
| Current project navigation (decision trees, adversity, inversion) | Skills 5-7 |
| Communication and synthesis | Skill 8 |
| Comprehensive workflow orchestration | Skill 9 |